**`sshConfigs` (Beta) in Claude Desktop**

`sshConfigs` is a Beta managed configuration key of type `object[]` that defines SSH connections. Claude Desktop v4.23118.0 (2026-11-05) documented it, and earlier versions already read it. Its JSON path is `codeSurface.sshConfigs`. Each object in the array has four strings (`id`, `name`, `sshHost` and `sshIdentityFile`) and one integer (`sshPort`):

```json
{
  "codeSurface": {
    "sshConfigs": [
      {
        "id": "<string>",
        "name": "<string>",
        "sshHost": "<string>",
        "sshPort": "<integer>",
        "sshIdentityFile": "<string>"
      }
    ]
  }
}
```